**Q: I've maintained a macOS app on the Zoom Meeting SDK for a while and I'm about to move to a newer SDK version. Does the Zoom plugin for Claude point to anything for finding APIs or spotting what has shifted?**

Yes. For the Zoom Meeting SDK on macOS, the plugin says to use `../macos/references/macos-reference-map.md` for two jobs: API discovery and upgrade drift checks. The first is finding the APIs you need, and the second is checking for drift when you upgrade. That relative path is given in `skills/meeting-sdk/references/macos.md`, the "Meeting SDK (macOS) Pointers" file of the partner-built Zoom plugin in Anthropic's `knowledge-work-plugins` GitHub repository. For macOS Meeting SDK questions in general, the pointer file's starting place is a different file, `../macos/SKILL.md`.